**Q: The native Zoom SDK is just too big for us, but we'd still like meetings to appear inside our app. Any way around bundling it?**

One alternative in the SDK Size Optimization guide of the Zoom plugin (Anthropic's knowledge-work-plugins repository) is to load the Zoom Web SDK in a native WebView pointed at a meeting page you host.

```swift
// iOS
let webView = WKWebView(frame: view.bounds)
webView.load(URLRequest(url: URL(string: "https://your-app.com/zoom-meeting")!))
```

```kotlin
// Android
webView.loadUrl("https://your-app.com/zoom-meeting")
```

The guide offers this for cases where SDK size is prohibitive. It has no native SDK size impact, but it reduces access to native features, and it requires both WebView setup and web hosting.